If a client closes the SSE response stream of an in-progress MCP request, the server is obliged (MUST) to regard that request as cancelled, with no separate message arriving to confirm it. This is how cancellation works on Streamable HTTP in the Model Context Protocol (MCP) 2026-07-28 specification. A server on this transport should not wait for a `notifications/cancelled` notification from the client, since none is required or expected; the disconnect is the signal.